A genealogy society's research helper numbers each transcribed parish record, pastes them into the prompt, and asks Claude to add footnote numbers. A script then maps the numbers back to records. The developer would like attribution that doesn't depend on this workaround.

This is a RAG (Retrieval-Augmented Generation) application: it retrieves documents and has Claude answer from them. Search result content blocks on Claude Platform exist to attribute such answers to a developer's own documents. Each record is sent as a `search_result` block with `citations` enabled, and a supported model such as `claude-sonnet-5-6` cites it the same way it cites web search results. Every citation carries the `source` and `title` that the developer provided.

```json
{
  "type": "search_result",
  "source": "kb://parish-register-88",
  "title": "St. Anne Baptism Register, Volume 3",
  "content": [{ "type": "text", "text": "Thomas Reed, baptized in spring." }],
  "citations": { "enabled": true }
}
```